**Who actually emits the spans when Claude requests are traced with OpenTelemetry: my code or Anthropic's servers?**

*I'm sketching our architecture and want to draw the arrows correctly.*

Either one can, and so can both. Claude Platform has two sources of OpenTelemetry (OTel) tracing. SDK tracing comes from the Anthropic SDK, and API tracing comes from the Claude API itself. Neither depends on the other, so you can enable SDK tracing alone, API tracing alone, or the two together. A span is one step in a trace, such as a model request. When both sources are on, a request's SDK spans and its API spans appear in one trace, so your diagram can show two arrows ending in the same record.